**Code Review gives every repo the same depth of review, right? We'd like something lighter for most and more thorough for one core service.**

Review depth became configurable with the Claude Code 2.1.304 release of October 19, 2026, which added review levels to Code Review. There are three: Quick, Standard and Deep, with Standard as the default. Owners choose the level for the organization, and they can also give individual repositories a level of their own. For your setup, an Owner could select Quick for the organization and assign Deep to the repository that holds the core service.